**Worked example: a Docker Compose team upgrades self-hosted Claude Managed Agents from 0.15.0 to 0.20.0**

The team runs two servers, has its own Compose file with mounts, and reaches the database through a provider-managed PgBouncer pooler in transaction mode.

They start by leaving transaction mode. Two servers at 29 connections each means allowing 58 in the database and the pool. At a quiet hour they switch the pooler to session mode. The provider manages it, so they restart their servers straight away from the running stack's directory, using the 0.15.0 service name:

```bash
docker compose restart cma-onprem
```

A later release would use `cma-server` there, and a Kubernetes deployment would run `kubectl -n cma-server rollout restart deployment -l anthropic.com/role=server`. Once the restart ends, they start a session to confirm that things work.

Next come the files. The new release's Compose files sit one level down in `compose`, so `./bin` in their own file turns into `../bin`, and the service `cma-onprem` turns into `cma-server`. Across the new `.env`, `compose.config.yaml`, and Compose files, container paths move from `/etc/cma-onprem/` to `/etc/cma-server/` and from `/run/cma-onprem/` to `/run/cma-server/`. One engineer suggests a global replace. They reject it, because a renamed host path, the text ahead of the first colon in a `volumes:` line, makes Docker mount an empty directory.

Finally, 0.15.0 falls under the rules for 0.17.0 or earlier. A migration fails through a pooler in transaction mode, and the remedy is a direct connection in `store.migrate_database_url`. They also confirm that `store.control_database_url` and `store.listen_database_url`, where set, reach the same database as `store.database_url`.